After a run finishes, you might ask which tools the agent used, what the session cost, or what was said in each thread. The Claude Managed Agents beta answers these questions without code in the Console's session viewer, which covers transcript, threads, cost and per-tool stats. To open the viewer at a single event, append `?event={event_id}` to its link. For the earlier stage of building an agent, the Console has quickstart templates that are identified by name.